A developer who runs many sessions with the same coding assistant setup only needs to define that setup one time. In the Claude Managed Agents beta, the model, system prompt and tools are stored in a reusable, versioned resource, and every new session points to the resource by its ID. This resource is the agent, and it makes a configuration easier to manage when many sessions share it.